Grace followed the advice in her Python agent's error and installed Claude Code natively on Windows, yet the next run still ended in `Refusing to execute batch script`. Her code still has `cli_path` set to npm's `claude.cmd`.

The Python Claude Agent SDK skips its search for the CLI while `cli_path` is set, so a native install has no effect until that option changes. The goal is to hand the SDK a native executable rather than a `.bat` or `.cmd` script, and there are three steps to choose from:

* Point `ClaudeAgentOptions(cli_path=...)` at a `claude.exe`, or remove the option.
* Install Claude Code natively in PowerShell: `irm https://claude.ai/install.ps1 | iex`
* On x64 Windows, install the `claude-agent-sdk` wheel, which bundles `claude.exe`.

Since Grace already has the native install, deleting `cli_path` lets the SDK discover `claude.exe`.